**On-call here. Does Claude Tag wait for me to paste an alert, or will it dig in first?**

It can go first. Claude Tag, which is Claude in Slack, has a "Watch monitors and alerts" use case for on-call and SRE (site reliability engineering) teams. In it, Claude checks dashboards on a schedule and investigates alerts before anyone asks. This work depends on a monitoring connection: Datadog, Sentry or PagerDuty has to be linked for the channel by an admin. To see whether your channel has one, send `@Claude what can you access from this channel?`, and ask an admin to add the tool if it doesn't appear.